The sample ad creative policy in Anthropic's claude-cookbooks content moderation example, written for the made-up Northwind Media Network, draws on two kinds of input. Some conditions concern the creative itself: its text, whether a brand name or logo is visible, and the people depicted. Others concern campaign context, namely minimum-age targeting, region, channel and account type. Clause 4.1 handles missing data: when minimum age is unset, the ad is treated as reaching all ages, and restricted categories (alcohol, gambling, weight loss, financial services) are rejected regardless of creative content.